**Q: An old runbook of ours says step one for admin automation is always "generate an Admin API key." We use Claude Models on Google Cloud (Anthropic managed). Does that step apply?**

It doesn't. On Claude Models on Google Cloud (Anthropic managed), you use that platform's own credentials in place of an Admin API key. The same rule holds for Claude Platform on AWS.

The runbook's step belongs to organizations managed in the Claude Console (`platform.claude.com`), which use a Console Admin API key or a token with the `org:admin` scope, and to those managed in Claude Enterprise (`claude.ai`), which use an Enterprise Admin API key. Before porting scripts, check which Admin API endpoints can be called on your cloud platform.